**Decision guide: which `drop_block_probe.py` run answers your question**

Claude Fable 5.2 and 5.1, Claude Mythos 5.2 and 5.1, Opus 5.5+, Sonnet 5.5+ and Claude Haiku 5.5 have preserved thinking: each `thinking` block's `signature` is bound to the `system` prompt, the `tools` and the messages before it. If an application edits that history, the Claude API rejects the request or removes the block, depending on whether `thinking.block_binding.prefix_mismatch_behavior` is "error" or "drop_block". The Python script `shared/preserved-thinking-migration/drop_block_probe.py` replays a directory of captured conversations, one per file, to find such breaks. Choose the flags that follow `captures/` by what you want to learn.

| Question | Flags | What happens |
|---|---|---|
| Is my capture valid? | `--dry-run` | Validates it, prints the plan, sends nothing |
| Is anything broken, and where? | `--yes --count-tokens --mode error` | Free pass in which 400s mark the breaks |
| How many blocks were lost? | `--yes --json probe.json` | Paid `drop_block` replay |
| What does the rejection say? | `--yes --mode error` | Replay in "error" mode, for the 400 text |

The second row works because `/v1/messages/count_tokens` applies the same conversation check as `/v1/messages`. In "error" mode it answers with the identical 400. In "drop_block" mode it answers 200 and omits the dropped block from the total. The endpoint is free and samples nothing, so run it before any paid replay.

Its limit is the reason for the third row. The count endpoint returns no `input_transformations`, the response array that lists each removed block, so it cannot say how many blocks were dropped.

Only runs with `--yes` reach the API. With no flags, the script prints its plan and stops. To keep a first run small, add `--max-requests` or `--max-conversations`.